**A Claude model came out after we installed our self-hosted Claude Managed Agents server. Is there one procedure for using it?**

No, the procedure depends on `inference.provider`, the server setting that decides where model calls go. For a model that's newer than your server's release, the cases are these:

- With `anthropic` (the Claude API) or `bedrock` (Amazon Bedrock), you usually do nothing.
- With `vertex` (Claude Models on Google Cloud, Google managed) or `foundry` (Microsoft Foundry), you add the model to `model_id_overrides`.
- With `gateway` (a model gateway that you run), you add the model to `model_map`.

If you change any setting to support the newer model, restart your servers afterward.